It is the first week of spring semester, and Lena has inherited a criminal defense case from a student who graduated. She does not want to make the client tell the whole story again. Down the hall, her supervising professor wonders whether any clients have gone quiet.

The communication log in the `client-comms/` folder of the Claude for Law School Clinics plugin (legal-clinic) addresses both concerns, according to that folder's README. For continuity at handoff, an incoming student can read the case's `log.md` and know the client's story without re-interviewing. For pattern visibility, the log lets trends surface; the README's example is that five voicemails unreturned over six weeks is a supervision flag. Lena reads the log before her first call, and the professor looks through entries for a run like those voicemails.